The only person who knows how a catering company handles large event bookings is retiring in two months. Nothing is written down, and her colleagues disagree about who is responsible for each step.

The `process-doc` skill in the Operations plugin for Claude is intended for cases like this. It documents a business process with flowcharts, RACI, and SOPs. A RACI is a chart that clarifies who owns what, and an SOP is a standard operating procedure. The skill's listed uses include formalizing a process that lives in someone's head, building a RACI to settle ownership, and writing an SOP for a handoff or audit.

The company's general manager could add the Operations plugin from the Claude plugin marketplace and request all three outputs: a flowchart of the booking steps, a RACI for the disputed responsibilities, and an SOP for the handoff to the successor.